Photo captions for a real-estate listing site used to come from Claude Opus 5 with reasoning turned off, a tight output cap, and Python that grabbed the first piece of the reply. On Claude Fable 5.2, the first piece is no longer the caption.

Claude Fable 5.2 always has adaptive thinking on, and `thinking` blocks come first in the response content. Code that reads by position needs to select content blocks by `type`:

```python
caption = content[0].text  # Before: by position

caption = "".join(
    block.text for block in content if block.type == "text"
)  # After: by type
```

The cap deserves attention too. `max_tokens` covers thinking plus response text, so a value sized for a one-sentence caption now has to hold both. Any workload that ran on Claude Opus 5 with thinking disabled should revisit that number.